A help-desk tool at a film production company shows support staff each person's recent Claude sign-ins and sign-outs. For freelancers with personal email addresses, the timeline stops in mid-November, while employees' timelines continue.

The tool reads the Compliance API Activity Feed, which changed on November 13, 2026. It stopped recording activities that belong to a member's account for every member. These include sign-outs, account deletions, and sign-ins by email link or social login. From then on, the feed recorded them only when the member's email address is on a domain that the parent organization has verified.

Activities recorded before the change stayed in the feed, which explains why the freelancers' older entries remain. SSO sign-ins continued to be recorded as before. The tool should not read a missing sign-out for a member on an unverified domain as a sign that none happened.